**Decision guide: `"first-wins"` or `"merge"` for Claude Code managed settings**

An organization can deliver Claude Code policy to one machine through more than one channel, for example server-managed settings from claude.ai plus a `managed-settings.json` file. The `managedSourcesBehavior` key determines how Claude Code treats the additional sources. It accepts two values, and the ranking of sources is identical under both.

| Question | `"first-wins"` | `"merge"` |
|---|---|---|
| Default? | Yes | No |
| What applies? | One source, selected by rank | Every admin source that delivers a policy key |
| Lower-ranked admin sources | Ignored, except for cross-source keys | Combined by kind of key |
| Version note | Default behavior | Needs Claude Code v2.1.242 or later |

Two terms in the table need definitions. An admin source is remote settings, MDM or OS-level policy, or the managed settings files. A policy key is any settings key except `managedSourcesBehavior` and `wslInheritsWindowsSettings`.

**Keep `"first-wins"`** when one channel holds the whole policy. `/status` then reports which source Claude Code used and which ones it skipped.

**Choose `"merge"`** when different channels carry different parts of the policy and all of them should apply. Confirm first that machines run v2.1.242 or later. The HKCU registry on Windows stays out of the merge, since users can write to it and it isn't an admin source.

Some keys don't depend on this choice. Under either value, Claude Code reads cross-source keys from every admin source. Examples are the sandbox locks (`sandbox.network.allowManagedDomainsOnly` and `sandbox.filesystem.allowManagedReadPathsOnly`), `forceRemoteSettingsRefresh`, and the per-variable `env` merge. HKCU is excluded from that reading too.